The skill-creator is built into Claude Cowork and turns a finished workflow into a Skill, an instruction file for repeating a specific task. The user runs through the workflow with Claude the way they normally would, then asks Claude at the end of the work to create a skill. The skill-creator captures the steps, the templates and the source locations involved, so the next run of that workflow takes one prompt.